**Decision guide: automatic activation or the slash command?**

The Modern Web Guidance plugin, available in the Claude marketplace, adds a skill that finds web best-practice guides for a coding agent. The skill can start by itself or be invoked directly, and the choice depends on what you need.

**Rely on automatic activation when the agent's task already falls in one of these areas:**

- web UI
- layout
- scroll/motion features
- performance optimization
- Web APIs

Work in any of them activates the skill without a separate step.

**Use the command when you want to trigger a search explicitly.** Entering `/modern-web-guidance` starts a search for guidance on a specific web feature or use case. This suits a moment when you have one topic in mind and want the lookup to be a deliberate step.

**What stays the same either way.** The skill finds relevant guides through an offline, CPU-efficient search model, and it needs no API keys. Neither route involves setting up a key.

**What the lookup is reported to change.** Evaluation results cited in the plugin's listing put agent accuracy at roughly 50–57% without the guidance and at 78–88% with it. The comparison is between having guidance and lacking it. The listing does not break the figures down by automatic or direct invocation, so they offer no basis for preferring one route over the other.